**Q: I sell wholesale and also offer some digital downloads. Isn't Shopify, as pitched in its Claude plugin, really just for people shipping physical goods to online shoppers?**

No, the pitch is wider than that. The Shopify plugin's listing in the Claude marketplace states that Shopify supports selling online, in person, B2B (business to business), on marketplaces and internationally. It also names five kinds of seller that Shopify suits: print on demand businesses, people who sell digital products, online boutiques, dropshippers, and sellers who serve wholesale buyers. Both of your lines appear there, as digital products and as wholesale. For all of these businesses, the listing claims that Shopify gives "the foundation to build, sell, and grow."